# Worked Example: Wiring Up a Feature in the Zoom Meeting SDK for Windows

Suppose a developer's Windows application already joins Zoom meetings and now needs chat. The zoom-meeting-sdk-windows skill, from the partner-built Zoom plugin in Anthropic's knowledge-work-plugins repository, says that every feature of the Zoom Meeting SDK for Windows follows a universal 3-step pattern. `[Feature]` below is the skill's placeholder for a feature's name.

First, the developer asks the meeting service for the feature's singleton controller:

```cpp
meetingService->Get[Feature]Controller()
```

Second, the developer writes a listener class that derives from the feature's event interface:

```cpp
class MyListener : public I[Feature]Event { ... }
```

Third, the listener is registered, after which the controller's methods can be called:

```cpp
controller->SetEvent(listener)
```

Adding polling later takes the same three steps. By the skill's count the pattern works for all 35+ features, among them audio, video, recording, participants, screen sharing, breakout rooms, webinars, Q&A and whiteboard.

Now suppose the listener is registered but its callbacks never run. The skill names the Windows message loop as the number one reason that callbacks don't fire. It is also the third topic in the skill's path for newcomers, after the SDK architecture pattern and the authentication pattern.

If the application then moves to a custom UI, the skill says 13 virtual interface methods are required. The developer also has to decide between SDK-rendered video and a self-rendered approach that uses raw data. SDK rendering, the skill notes, involves child HWNDs (window handles) and D3D (Direct3D).